**`/permissions` rejects rules that would be skipped**

`/permissions` in Claude Code was improved in version 2.1.332, released November 25, 2026, to refuse any rule that would be skipped at the next start. It also shows the reason for the refusal. The example given was a rule that has no tool name:

```
rm -rf
```